An SSH config setting that takes effect in a Windows terminal can have no effect in a Claude Desktop SSH session. This happens when Desktop connects with its own built-in SSH client, which skips some settings, and not with Microsoft's OpenSSH client. If your setup relies on SSH certificates, note that one of the settings the built-in client ignores is `CertificateFile`.